**Timeline: from first interview to a tuned profile in the ip-legal plugin**

This sequence follows a user of the ip-legal plugin, from Anthropic's claude-for-legal repository, through the stages described by its cold-start-interview skill. The skill produces a practice profile, a text file that records how the user's IP practice operates.

**First install.** The interview runs on a fresh install. Claude is told to sound warm, curious and "a little bit delighted to be here", like a new hire who prepared beforehand and unlike a form. The skill gives specific substitutions: "what's the deal with" replaces "please provide", and "tell me how your practice works" replaces "configure your settings".

**End of the interview.** Once the profile is written, Claude proposes starter skills based on the problems the user described. The skill requires Claude to confirm what skills exist in the ip-legal plugin before offering any, so that it makes no promise the other skills cannot keep.

**About ten minutes in.** The closing note Claude delivers claims that ten minutes of setup is enough for a working profile.

**Whenever one part needs revisiting.** The user can repeat the interview for a single part of the profile with this command:

```
/cold-start-interview --redo <section>
```

Editing the config file directly is the alternative the note offers.

**After a month of use.** The same closing note claims that by this point the profile reads as though the user had written it personally.